Time-off requests can be both created and cancelled through Claude when it is connected to a Deel account. Cancellation has the tool `cancel_time_off_request`, and creation has its counterpart `create_time_off_request`. Both come with the Deel plugin in the Claude marketplace, whose listing places time-off next to contracts, payments and payroll calculations as work that users can manage in natural language.